Semantic search, the embedding-based retrieval method in a RAG (retrieval-augmented generation) pipeline, can struggle with specific identifiers. Given a query for the incident ID "INC-2023-Q4-011", it might return parts of a document that seem semantically similar but don't hold the information the user needs. This can happen even when the exact ID appears multiple times in the relevant parts. The Claude Academy course "Claude with Amazon Bedrock" uses this case to show why meaning-based retrieval isn't enough for every query.